**What is KIM in Masnet?**

KIM is Masnet's document assistant, and it answers with citations. In the Masnet plugin for Claude, which deals with Chile's public procurement, you reach it through the `masnet-bases-y-kim` skill. That skill does two things: it reads what a tender's bases (the tender documents), annexes and forum require, and it asks KIM questions. It is meant for cases where a person asks what the bases of a tender say or demand. A bidder reviewing a Mercado Público tender could, for instance, ask what its annexes require.